**I've been doing SEO for years, but checking whether AI assistants mention my company is new to me. How does Rampify's Discovery research test that inside Claude?**

Discovery research in the Rampify plugin simulates the questions a buyer would ask. Six playbooks shape those questions: category visibility, comparisons, scenarios, developer workflow, narrative and market opportunity. The questions are written fresh in your conversation. Claude then answers them, and Rampify records two things from those answers: whether your business comes up, and which sites get cited. The division of labor is that Claude produces the answers and Rampify keeps the record of mentions and citations.